**`ANTHROPIC_ENVIRONMENT_KEY`**

`ANTHROPIC_ENVIRONMENT_KEY` holds the environment key, which authenticates a Claude Managed Agents self-hosted worker (beta) to its queue on the Claude API. Export it on the worker host alongside the environment ID:

```bash
export ANTHROPIC_ENVIRONMENT_KEY="sk-ant-oat01-..."
export ANTHROPIC_ENVIRONMENT_ID="env_..."
```

The value comes only from the Claude Console, by opening the environment and clicking **Generate environment key**, even if the environment was created through the API. Such keys don't work when Managed Agents is used through a cloud platform, where the worker presents that platform's credentials.